**Q: Last I checked, Code Mode in Claude Code had no `/fork`, no `/background` and no Remote Control. Do I still have to leave Code Mode to get them?**

That's out of date. All three were added to Code Mode in Claude Code 2.1.339, released December 7, 2026: Remote Control, the `/background` command and the `/fork` command. If they are missing from your Code Mode session, run `claude --version` in your terminal to see whether your installed version is older than 2.1.339.